Claude for M365 contacts `claude.ai` even when an organization runs it against its own Vertex AI, Bedrock, Azure, or gateway endpoint, because every deployment asks there which features to display. The call names the Office app and the device identifier, and it adds the Entra ID tenant ID if the user is signed in to Office. An email address, account ID, and organization ID join those values when the sign-in uses a Claude account. These calls are the add-in's feature-flag requests.